**`claude doctor` also stops on an unparseable policy document**

Switching to `claude -p`, an Agent SDK session, or a background session won't get around a managed settings document that Claude Code can't parse. Those modes hit the same error as an interactive session, and so do most subcommands, `claude doctor` among them. Valid JSON objects with schema problems are a separate case and don't trigger it. The error in question reads `Managed settings document could not be parsed as a JSON object`.